**`http.sslVerify` and git plugin marketplaces**

Setting git's `http.sslVerify` to `false` doesn't switch off certificate verification when Claude Desktop on 3P clones a git plugin marketplace, the repository that holds a `marketplace.json` catalog of Claude plugins. The scope makes no difference: whether `false` is set for every address or only for the marketplace's address, verification stays on for the clone.